Level 3+, titled Resources, covers the bundled files of an Agent Skill on Claude Platform, and its token cost is none until a file is accessed. What happens on access depends on the kind of file. A reference file such as `REFERENCE.md` loads into context when Claude reads it. A script such as `fill_form.py` runs through bash, and only its output enters context. An Agent Skill is a directory whose main instructions live in `SKILL.md`, with these files stored beside it.